**Same screen-driving agent, two clouds, one failure**

A property-management company has an agent that operates a listings portal on screen to post vacant apartments. One deployment runs on Amazon Bedrock and another on Microsoft Foundry. Both declare the `computer_20251124` tool. After both move from Claude Fable 5.1 to Claude Fable 5.2, only the Foundry deployment starts returning 400 errors.

The split follows the platform. Claude Fable 5.2 rejects the earlier `computer_20251124` computer use tool with a 400 error on every platform except Amazon Bedrock. That covers the Claude API, Claude Platform on AWS, Google Cloud and Microsoft Foundry. On those platforms, move computer use to the toolset by declaring `computer_toolset_20260801` in place of `computer_20251124`. The Foundry deployment needs that change. The Amazon Bedrock deployment falls under the exception and doesn't get this error.